Token size in Resumable Messages, the Claude API beta feature for continuing a stopped turn, varies from one response to the next. The resumption token grows with the incomplete block. It also counts toward the request size limit, and on a cloud platform the limit that applies is that platform's own. Because the length is not fixed, the token must not be stored in a column or header with a size limit.